Users of a supplier vetting dashboard stare at a spinner while dozens of agents examine vendor documents in the background. The product team wants a progress view, plus a way to drill into a single agent's work.

Dynamic workflows in Claude Managed Agents (beta) can be followed at two levels. A workflow run is the server's background execution of a program that the agent wrote to run many agents. Events for the run arrive on the session's event stream, so the dashboard can follow the overall job from there.

For the drill-down, each agent in the run works in a session thread. The app can list those threads, read them and stream them, which lets a user watch one vendor's review as it happens. Dynamic workflows need `multiagent.type` set to `"multiagent_20261001"`, which Amazon Bedrock does not accept.